`BetaManagedAgentsWebFetchURLSourceToolFilterParams` is the web fetch URL source tool filter in the Claude Managed Agents beta Agents API. It sets which tools' results contribute URLs that may be fetched. The accepted values are the string "all", the string "none", or an object whose type is "all", "none", "only" or "except". Responses use the object form, so the shorthand "all" corresponds to this object:

```json
{ "type": "all" }
```